**`client.beta.agents.create`**

`client.beta.agents.create` is the Anthropic Python SDK call that creates a Claude Managed Agents agent, which pairs a model with a system prompt and a set of tools. It takes `name`, `model`, `system`, and `tools`, and a `metadata` dictionary can be added or left out.

```python
agent = client.beta.agents.create(
    name="cookbook-data-analyst",
    metadata={"anthropic_cookbook": "claude-cookbooks/data-analyst-agent"},
    model="claude-sonnet-5-5",
    system=ANALYST_SYSTEM_PROMPT,
    tools=[
        {
            "type": "agent_toolset_20260401",
            "default_config": {
                "enabled": True,
                "permission_policy": {"type": "always_allow"},
            },
            "configs": [
                {"name": "web_search", "enabled": False},
                {"name": "web_fetch", "enabled": False},
            ],
        }
    ],
)
```

In this Claude Cookbook data analyst example, the system prompt accounts for most of the output quality.